**Now that unified HIPAA is applied, does it matter what order I enable Remote Control, cloud sessions, and unified Claude?**

Yes. Wait one hour after applying the unified HIPAA configuration to your Claude Enterprise organization, then go in this order, turning on only what your policies allow:

1. Unified Claude, which combines chat and Cowork: open Organization settings > Capabilities, make sure chat and code execution are on, then turn on Chat and Cowork unified.
2. Cloud sessions and Remote Control: open Organization settings > Claude Code and turn on cloud sessions first, then Remote Control.

Organizations that use custom roles also need to confirm that each role includes the feature.